**Q: Someone on our team set `CLAUDE_CODE_AUTO_MODE_SERVER` to `0` on the self-hosted runners that we use for PR Steward. Can we leave it like that for good?**

No. Setting `CLAUDE_CODE_AUTO_MODE_SERVER` to `0` is a temporary setting, and it should come off the self-hosted runners that run PR Steward. The order matters. First, make sure that any proxy or gateway in your setup passes auto mode's server review through. Once that's confirmed, remove the variable from the runners.

Keep the version requirement in view while you're changing runners: from February 16, 2027, they need Claude Code v2.1.345 or later to run PR Steward.